**My Ruby monitoring script reads `last_error` from `delivery_health` on a beta telemetry destination, and it broke on 2.22.0. What moved?**

Anthropic Ruby SDK 2.22.0, released on 2026-12-16, removed deprecated fields from beta telemetry destinations. Read `last_error`, `last_error_at` and `last_success_at` under `delivery_health.traces` instead of directly under `delivery_health`.

Check your delete handling too: the API's response to a delete has `telemetry_destination_id` instead of `id`.

The same release added support for telemetry destinations outside beta. The beta resource stopped sending a beta value by default and took on the same fields as the generally available API.